**Q: When a peer message shows up in my session, I want to display who sent it and what it says as separate things. Does the Claude Agent SDK for TypeScript split those out?**

Yes. Version 0.3.205 of the TypeScript SDK added two structured fields to peer-message session events. The `name` field exposes the sender's display name, and the `body` field exposes the decoded message body. An inbox-style view can put `name` in the header and `body` underneath, reading each directly from the event. Both fields arrived in 0.3.205, so your project needs that version or a newer one to use them.